**Q: Got a card about our company launcher and the Claude Code version in a Code session. Usually I just resend my message when something hiccups. Will that clear it?**

Resending won't help here. When Claude Desktop on 3P shows a card because the corporate launcher, your organization's program for starting Claude Code, ran a version that Claude Desktop doesn't accept, sending another message brings the same card. Examples of such cards are `Your organization's launcher started a different Claude Code version` and `Your organization's launcher didn't start Claude Code`.

The cause is the version that the launcher runs, so report the card to the administrator who manages the launcher. The launcher needs to run the Claude Code engine at the path that Claude Desktop passes to it.